**Reading Coinbase market data, holdings and past orders from Claude**

Someone who wants to look at market data, check authorized balances and holdings, or review order history through Coinbase MCP (Model Context Protocol) can find a plugin for that in the Claude marketplace on claude.com. Two qualifiers apply: the access is read-only, and the balances and holdings covered are the authorized ones. The plugin is listed under the name Coinbase.